Off-brand colors, outdated logos, and missing legal copy can sit anywhere in a large folder of exported images. The job of finding them can be handed to Claude rather than checked file by file yourself. In Claude Cowork, Anthropic's product for delegating multi-step work, the model Claude Opus 5.5 can read such a folder at high resolution and spot all three kinds of issue.